Stating a goal and leaving the method to Claude is the working pattern behind Anthropic's Claude Cowork. Once the goal is set, Claude determines the route and carries a task with many steps through from beginning to end, using the files and tools the person has selected. Cowork can be reached in three places: on desktop, on the web and on mobile.